A logistics developer maintains two agents, both fixed to run inference in one geography. Updating the standalone one to a new model succeeds but drops that restriction. The same update on the second agent, which lists other agents with the same restriction, fails with a 400 error.

Both outcomes trace to `inference_geo`, the setting in a Claude Managed Agents (beta) agent's `model` field that pins where inference runs. An update to a new model that omits it makes the agent lose its pin. If the agent lists other agents that have the same pin, the API returns a 400 error instead.

Sending the pin in the update resolves both cases. In the Python SDK, with the retrieved agent in `agent`:

```python
client.beta.agents.update(
    agent.id,
    version=agent.version,
    model={"id": "claude-opus-5-6", "inference_geo": "us"},
)
```

Java and PHP spell it `inferenceGeo`, and C# and Go use `InferenceGeo`.